A construction software firm has switched Claude on in its twenty approved Slack channels and wants it silent in all the rest. Claude Tag, which puts Claude in Slack, needs four steps, done once:

1. If Claude Tag read-only mode is on, ask an organization owner to turn it off.
2. Have the owner turn off the default **Enable Claude Tag in Slack** on the **Slack** page of Claude Tag settings in claude.ai.
3. Have the owner turn on read-only mode, which stops people from turning Claude on by hand.
4. Audit every channel and workspace. Clear `enabled` on each workspace and unapproved channel that stores `true`.

Step 4 uses the Claude Tag API (beta, Claude Enterprise organizations only), where a null value clears a setting. In Python:

```python
client = anthropic.Anthropic()

client.beta.organization.claude_tag.slack_channels.update(
    "slch_011CZkZmRt4vNq8sHbYw2KdX",
    settings={"enabled": None},
)
```

The cleared channel then inherits the setting again.